The arguments a client sends to a tool in a Rust `rmcp` Model Context Protocol (MCP) server are described by a struct that derives `serde::Deserialize` and `JsonSchema`. In the example weather server, looking up alerts needs a two-letter US state code such as CA or NY, held as a `String` in `MCPAlertRequest`. Looking up a forecast needs a pair of `f32` coordinates, held in `MCPForecastRequest`.

```rust
#[derive(serde::Deserialize, JsonSchema)]
pub struct MCPAlertRequest {
    state: String,
}

#[derive(serde::Deserialize, JsonSchema)]
pub struct MCPForecastRequest {
    latitude: f32,
    longitude: f32,
}
```